The on-call runbook at a laundromat payments startup says "404 means wrong path" for the job checking Anthropic's signed access record. Last night the path was fine, and the secret had simply not been mounted.

For the Compliance API endpoints of the Access Transparency transparency log (beta), the runbook needs these entries:

- `401`: the key is invalid, deactivated or expired.
- `403`: the key lacks the required scope, `read:compliance_activities`.
- `404` for the credential: no key was sent, or the key is neither a Compliance Access Key nor a Console Admin API key.
- `404` with a valid key: the requested position is unavailable, or the key has no log to read.

That last case cannot be narrowed down from the response. An organization outside the key's scope, a nonexistent organization and one whose log has not been created yet look the same by design.